An organization that wants to build a constrained product on Specialized Access capability faces two obligations tied to that step: a formal review of the productization, and compliance with any further requirements that Anthropic puts in writing. The product is classed as an Offensive Constrained Offering, since Specialized Access is above the Defense Access tier, and its tier is stated in its Offering Approval. Both obligations belong to version 1.0 of the Anthropic Cyber Defender Program Requirements, dated effective November 16, 2026, for organizations approved through the Cyber Verification Program.